**Definition lifetime of an async-answered tool (Claude Messages API)**

The definition of a tool is needed for the rest of a conversation once one of its calls has been answered asynchronously, meaning with a `tool_result` whose `status` is `"running"`. Every later request must include the definition, even after that call has ended. A request that omits it returns a 400 error. For a custom tool that Claude should no longer call, leave the definition in place and withdraw the tool with a `tool_removal` block. That block belongs to mid-conversation tool changes, which are in beta.